At a game studio, an experiment that generates dialogue in bulk keeps crowding out the live in-game hint system, and the studio also worries about a runaway bill. Both projects share one organization on the Claude API.

Workspaces, which split an organization's API usage by project, environment or team, address this. Each workspace can have its own custom spend limit and rate limits, which guard against overuse and keep resources fairly distributed. The studio can put the experiment in its own workspace, cap its monthly spending, and hold its requests or tokens per minute below the organization's level.

These controls work in one direction only. A workspace limit can keep a workspace under the organization's limits, but it cannot raise them. Entering a large number for the hint system's workspace would not give it capacity beyond what the organization has.